**Q: I've managed teams for years and we always list owners for each project. Do the AI agents really need to go on that list too?**

They do. When a team prepares for multiplayer AI, meaning agents joining the team's work, Claude Academy's course "Building Effective Human-Agent Teams" asks whether it is written down who owns what, and it explicitly counts agents among the owners. The risk it names is duplication: where roles are unclear, the same work gets done twice. Suppose nobody has recorded whether the weekly status summary belongs to an agent or to a project lead; both may end up producing it. Extend your existing owner list so that each agent's responsibilities appear in writing next to those of the people.